**Q: I'm putting together a short briefing for my leadership team, and someone is bound to ask whether other companies actually feel good about AI agents. Is there a survey number I can cite?**

The 2026 State of AI Agents Report has one. In the survey conducted with Material for that report, 96% of respondents felt optimistic about the business impact of AI agents at their company. The question concerned respondents' own companies, and the figure measures sentiment rather than realized results. The report presents it as similar in sentiment to a finding from Anthropic's 2025 Economic Index, which showed businesses deploying AI where model capabilities were strong and where automation created real economic value.